Result modification is one of the controls offered by the Claude SDK tool runner, the beta helper that automates the tool-calling loop. Your code can mutate a tool result before it goes back to Claude. One use is adding `cache_control` to the result for prompt caching. Another is transforming the tool's output, so that Claude receives the changed version.